**New key required, or edit the one we have?**

*We want to restrict our Anthropic CMEK key to named workspaces. A coworker says that means building a fresh AWS KMS key. Can't we change the existing one?*

You can replace the policy on the existing customer-managed encryption key (CMEK). It takes five steps in the AWS KMS console at https://console.aws.amazon.com/kms:

1. Open the key and click the **Key policy** tab.
2. Click **Switch to policy view** if you see it.
3. Click **Edit**.
4. Replace the JSON with your new key policy.
5. Click **Save changes**.

The new JSON should contain the workspace-limited `AllowAnthropicCMEKCrypto` statement, filled in with your Anthropic organization ID and the compartment ID of every workspace that uses the key. If this key already protects data, its policy needs one more statement.